**One wrong turn, and every agent halted**

A legal-research assistant built on Claude Managed Agents divides a question among several agents, each working in its own thread of one multiagent session. The developer added a "halt coordinator" button, expecting only the lead agent to pause while the helpers kept reading case law. Pressing it froze all of them.

That behavior is by design. The button sends `user.interrupt`, the event that stops an agent mid-task. When it carries no `session_thread_id`, it reaches every non-archived thread, the primary thread included. Leaving the field out does not mean "primary only."

To stop a single thread, name it on the interrupt. With the TypeScript SDK's beta sessions API:

```ts
await client.beta.sessions.events.send(sessionId, {
  events: [{ type: 'user.interrupt', session_thread_id: threadId }],
});
```

The version without the field belongs behind a separate "stop everything" control.